`--from-file=setup-token=/dev/stdin` tells `kubectl` to fill the `setup-token` key of the `tunnel-setup` Secret from standard input. A Claude Enterprise MCP tunnel install uses it to store an Owner's setup token, which lets the setup component add its CA through the tunnel certificate API (in beta). The first line clears any earlier copy of the Secret.

```bash
kubectl -n mcp-tunnel delete secret tunnel-setup --ignore-not-found
(
  printf 'Setup token: '; read -rs TOKEN; echo
  [ -n "$TOKEN" ] && printf %s "$TOKEN" |
    kubectl -n mcp-tunnel create secret generic tunnel-setup \
      --from-file=setup-token=/dev/stdin
)
```

Paste the token at the prompt, and expect `secret/tunnel-setup created`.